**What's the `cmek` field, and does it apply to all my requests?**

It is the customer-managed encryption key control in Google-managed project data controls, the Claude API beta object for Claude on Google Cloud's Agent Platform. The control describes the key in your own Google Cloud KMS that is set for each region.

Its coverage has limits. The project-level `cmek` control covers two kinds of request from the project: those that name no user profile, and those that name a user profile with no key of its own for that project. A request naming a profile that does have its own key for the project is outside that set. Reading the field requires `google-managed-data-controls-2026-09-01` in the `anthropic-beta` header.